**Q: When does the Agent SDK read from my session store with `load`, and should I throw when the session isn't there?**

Return `null` (Python `None`) for an unknown session. `load` is the required read method of a Claude Agent SDK `SessionStore`, the adapter that mirrors transcripts to your backend. The SDK calls it before the subprocess spawns in two situations: when `resume` is set, and when `continue: true` resolves the newest session in the store. It also serves listing. If your store has no `listSessionSummaries` method, listing falls back and calls `load` once per session. The Python signature shows the nullable result:

```python
async def load(self, key: SessionKey) -> list[SessionStoreEntry] | None: ...
```